Twenty nurses tested a shift-swapping app, and Hana now has a long list of separate remarks. Some overlap, two flatly contradict each other, and one took her by surprise. She cannot tell which remarks form a pattern.

The third step of the synthesize-research skill addresses this stage. The skill is part of the product-management plugin in Anthropic's anthropics/knowledge-work-plugins repository, and it tells Claude to apply thematic analysis, the method it treats as core for synthesizing qualitative research. Claude is told to group the observations into themes, count how frequently each appears across participants, and assess how severe its impact is. It is also told to note contradictions and surprises, which covers Hana's two conflicting remarks and the unexpected one. The frequency and impact assessments then feed a priority matrix that sorts the findings.